The operations director of a moving company has admin rights in claude.ai but has never registered an internal tool. Her developer wants to write click-by-click directions for the truck-dispatch server.

For a server behind a Claude Enterprise MCP tunnel, an Owner does the following:

1. Open **Organization settings > Connectors** and click **Add** or **Add connector**.
2. Pick the custom connector option, and select **Web** if the dialog asks for a type.
3. Enter the connector URL, check or enter the name, and choose the authentication settings that the engineer specified.
4. Click **Add**, leaving **Tunnel OAuth configuration** off.

That setting's name is tempting, but it stays off in these standard steps. A different procedure can apply when the OAuth authorization server is inside your network or its source-IP allowlist blocks Anthropic, so the developer should check that first.